The five `source-extract` reads in the alts-brief skill of Anthropic's Claude for Financial Advisors plugin (iCapital, Addepar, CAIS, Orion Connect, Envestnet) go out every time, with one exception. When the tool search finds tools for more than one liquid-book platform, their Step 2 (liquid book) reads wait on a book-of-record question to the advisor, while every other read still goes in the first message. An additional alts platform that the advisor asks to have read gets its own dispatch in that same message, with the schema of Step 1 (the alts book), and is named in the brief's Sources line.